The gap between finding a vulnerability and fixing it is where much of vulnerability exposure lives, according to Anthropic's May 21, 2026 article on partners using Claude Opus for cybersecurity. Anthropic gave the reason: triage, prioritization, patch testing, and cross-team handoffs all take time. The article presents offerings from Accenture, TrendAI and Deloitte as work on closing this gap.